`office_agents/excel`, `office_agents/powerpoint`, `office_agents/word` and `office_agents/outlook` are the Compliance API `product_surface` values (product identifiers in session responses) for Claude for Microsoft 365, the Claude add-ins for those four apps. The local session endpoints at `/v1/compliance/apps/sessions/local` return these sessions, whether the add-in ran in the Microsoft 365 desktop apps or the web apps. Coverage is stable, and the endpoints are available only to Claude Enterprise organizations.